A hobbyist on Claude Max wants to tag 20 years of family letters with the Claude API. Her idea is to leave her plan's $100 USD monthly API credit untouched for three months, then spend $300 in one weekend.

The credits included with Max, Ultra, and Team plans can't be saved that way. Whatever is unused expires when the billing cycle ends, with no rollover. Fresh credits arrive each billing cycle, shortly after the plan payment is processed. Annual plans follow a monthly rhythm for both events: credits are delivered monthly and unused amounts lapse monthly, not once a year.

Splitting the letters into three portions works better. She processes one portion per cycle, starting after the new credit shows up in her linked Claude Console organization and finishing before that cycle closes.